**Q: I keep seeing the word "Aviary" next to FutureHouse's name. What is it, and why birds?**

Aviary is FutureHouse's open-source framework and environment for AI agents. FutureHouse's scientific agents operate within it, and it has two jobs: coordinating the agents' interaction with scientific tools and managing complex research workflows. Claude powers the reasoning across those agents.

The name follows FutureHouse's bird-themed naming convention, which also gave its agents the names Crow, Falcon, Phoenix and Owl. Anthropic's case study on FutureHouse explains the inspiration: birds are endowed with natural intelligence that is vastly amplified by their ability to use tools, much like FutureHouse's agents.